**Q: I'm new to this and want to come prepared. What should I have ready before I ask Anthropic's Marketing plugin for an email series, and what happens if I leave something out?**

Bring three things. The email-sequence skill in the Marketing plugin (from Anthropic's knowledge-work-plugins repository) instructs Claude to gather the sequence type, the goal and the audience.

The goal is what the sequence should achieve, for instance activating new users, converting leads to customers, reducing churn, driving event attendance or upselling to a higher tier. The audience covers who receives the emails, what stage they are at, and any relevant segmentation details such as role, industry, behavior triggers and lifecycle stage.

If you omit these, the skill tells Claude to ask you for them before proceeding.